**Required CI/CD variables for the Claude Code Agent Platform job in GitLab**

`GCP_WORKLOAD_IDENTITY_PROVIDER`, `GCP_SERVICE_ACCOUNT`, `GCP_PROJECT_ID` and `CLOUD_ML_REGION` are the four GitLab CI/CD variables required when Claude Code (GitLab CI/CD integration, beta) runs on Google Cloud's Agent Platform with Workload Identity Federation.

- `GCP_WORKLOAD_IDENTITY_PROVIDER` holds the provider resource name, without the `//iam.googleapis.com/` prefix.
- `GCP_SERVICE_ACCOUNT` holds the service account email.
- `GCP_PROJECT_ID` holds the Google Cloud project ID.
- `CLOUD_ML_REGION` holds the Agent Platform region, for example `us-east5`.